The Readwise plugin for Claude works with highlights in Reader documents through three tools: `reader_get_document_highlights`, `reader_create_highlight` and `reader_set_highlight_notes`. The first gets a document's highlights, the second creates a highlight, and the third sets a highlight's notes. They carry the `reader_` prefix and are listed separately from the plugin's `readwise_` tools for Readwise highlights, such as `readwise_create_highlights`.